**Turning Claude Tag API error codes into advice for an admin tool**

An internal tool that edits Bundles can show its users the next step along with the raw error. This Python table covers four status `400` codes from the Claude Tag API (beta, Claude Enterprise organizations only). `body` is the parsed JSON of an error response.

```python
ADVICE = {
    "domain_read_only":
        "This entry is read-only. Edit or remove it in claude.ai.",
    "credential_host_restricted":
        "Drop the host, or change the block entry in claude.ai.",
    "domain_limit_exceeded":
        "Delete an entry, or add the host to a suitable existing entry.",
    "credential_limit_exceeded":
        "Delete a credential, or use another Bundle.",
}

def advice(body):
    code = body["error"].get("details", {}).get("error_code")
    return ADVICE.get(code)
```

Domain entries allow or block hosts for a Bundle. `domain_read_only` follows an update or a delete aimed at a read-only one, with the message "the Bundle Domain is read-only".

The `credential_host_restricted` text is written for domain entry requests. There, the user tried to allow a host that's covered by a block entry the API can't change, such as a read-only entry or an entry in a Bundle that the API can't change. The message in that case is:

```text
match.hosts: a network rule of the organization that this API cannot change blocks requests to a host
```

Credential requests can return the same code with a different message, so the tool should show this advice only for domain entries. It should also add the fallback: when claude.ai doesn't list the block entry, ask the Anthropic account team.

"Suitable" in the domain limit advice means an entry whose action, ports, methods, and paths fit the new host. The two limit lines share the deletion option and differ in their second one.